**Gateway outage during an unattended run**

Dana administers her company's gateway, which returned 503 errors for an hour overnight. She wonders whether to tell colleagues to rerun their timed Claude jobs by hand.

For scheduled tasks (prompts saved with a schedule) in Claude Desktop on third-party (3P), the app retries by itself. If the inference provider or gateway doesn't answer, or returns a server error such as 500, 503, or 529, before Claude starts to respond, the app starts the run again up to eight times over three to four hours. Retrying stops at the task's next scheduled time. The user is notified of the first failure and of the final outcome. While the device has no network connection, the run waits.

Two cases get no retry: a 401 or 403 response, and a failure after Claude starts to respond.